**Q: I finally wrote a metrics prompt that works well in Claude in Chrome. Do I have to keep it in a note and paste it in each week?**

No, save it as a shortcut, which is a stored workflow that you can run again. Below a successful prompt there is a shortcut icon; click it to save the workflow. After that you have two ways to run it. You can set a schedule for when the workflow should run next, or you can trigger it manually by typing "/" and selecting the shortcut. A good moment to save is once the metrics pull covers everything you need.